A developer on Amazon Bedrock's bedrock-runtime who wants Claude to search a tool catalog and load definitions on demand must call the InvokeModel API, because the Converse API does not offer this capability. The same capability is stable on Microsoft Foundry, Claude Platform on AWS, Amazon Bedrock, Claude Models on Google Cloud (Google managed as well as Anthropic managed), and the Claude API. The feature in question is the tool search tool, supported on Claude 4.5 and later models.